Ingrid, a data engineer, has just written the class that connects her Python app to a tool server. She wants to check it by itself, without starting the whole application and chatting with Claude to see whether the connection works.

The Model Context Protocol (MCP) example in the Claude Academy course on Claude with Google Cloud's Vertex AI tests its client directly. Its custom `MCPClient` class, which wraps the MCP Python SDK's client session, is used as an async context manager that takes the server's command and arguments:

```python
async with MCPClient(
    command="uv", args=["run", "mcp_server.py"]
) as client:
    result = await client.list_tools()
    print(result)
```

With `command="uv"` and `args=["run", "mcp_server.py"]`, the client connects to the MCP server defined in `mcp_server.py`. Inside the block, `list_tools()` fetches the server's tools and `print` shows them. `MCPClient` is the project's own class, not one supplied by the SDK.